Once training has ended, the original training data is out of the model's reach: it cannot open that data or draw from it. What training produces is a grasp of general patterns in text, which is used to help people make new content. It is neither a database of stored passages nor a collage of existing work. This is how Anthropic describes large language models, including its own Claude models, when explaining model training to users of consumer products such as Claude Free, Pro and Max.